**Porting my tool-results handler over to programmatic tool calling. What changes in the reply, and when does the code's output show up?**

The user message doesn't change. As when a server tool is waiting on the Claude Messages API, it holds only `tool_result` blocks, one per client `tool_use` block. The request does gain a requirement: pass back the `id` from the response's `container` field.

In programmatic tool calling, your tools are called by code running in the `code_execution` tool, and that code pauses until you answer. The `code_execution` block's own result block arrives only once the code completes, which can take more than one round of tool results. Don't expect it in the very next response; keep answering each `tool_use` response the same way.